**What the typography-only prompt rules out**

The typography-only prompt in the Claude Cookbook guide "Prompting for frontend aesthetics" (October 21, 2025) is system-prompt text that steers Claude's font choices alone. It rests on the idea that typography instantly signals quality, so it excludes generic fonts: Inter, Roboto, Open Sans, Lato and default system fonts. The guide appends it to a base system prompt in a notebook that calls `claude-sonnet-5-5`. Its opening reads:

```text
Typography instantly signals quality. Avoid using boring, generic fonts.
**Never use:** Inter, Roboto, Open Sans, Lato, default system fonts
```